# Questions to settle before attaching a customer-managed key to an Anthropic Workspace

An Anthropic Workspace can be tied to a customer-managed encryption key (CMEK) through its `external_key_id`, the ID of the CMEK configuration the Workspace uses. The Anthropic Terraform provider's `anthropic_workspace` data source reports this value, and its documentation sets out the conditions below.

**Is CMEK enabled for the organization?** Setting `external_key_id` requires it. Key configurations are created with the External Keys API, and once the field is set, data stored for the Workspace is encrypted with the referenced key.

**Is this the key to keep?** The field is write-once. An attached key cannot be detached from the Workspace or replaced. Rotation is done on the underlying key in the cloud KMS, which leaves `external_key_id` unchanged.

**Is the organization on Claude Platform on AWS?** If it is not, the key configuration required by the CMEK integration guide includes a separate value used during key validation. If it is, there is no such value, and three further checks apply:

1. Supply the key's ARN as the value for an AWS KMS key, and confirm that the organization's own key is single-Region and in the Workspace's Region.
2. Check which AWS account holds the key. A key outside the Workspace's account can be attached only through an update to an active Workspace.
3. Check whether the key policy uses the compartment condition. The organization's own key is validated on attachment against the Workspace's `compartment_id`, the identifier of its encryption compartment, so that value must be in such a policy beforehand.